Platform-specific instructions for hosting a Claude Managed Agents agent's tool execution often come from the platform's own provider rather than from Anthropic. A developer already deploying on Vercel or Cloudflare can follow that company's guide to self-hosted sandboxes, which are in beta. Provider-published guides also exist for Fly.io, for GKE Agent Sandbox, and for AWS Lambda MicroVMs, so five options of this kind are among those you can start from.